**Design note: a label-based verdict service for claude.ai uploads**

*Context.* A security team wants its AI security server to allow or deny uploads on claude.ai by Microsoft Purview sensitivity label (MIP label). It uses file checks, a beta Inference hooks feature for Claude Enterprise organizations.

*Decision: leave **Send file content** off.* Anthropic reads a file's sensitivity labels and puts them in the file frame, the request that the server receives. The whole file travels in that frame only when **Send file content** is on, so a label rule doesn't require inspecting the full file.

*Inputs available to the rule.* Besides labels, the frame has the file's metadata, the app used, and the conversation ID if the app supplies it. The member's ID, email address and group names each appear when available, so the rule must tolerate their absence.

*Time budget.* The design assumes that **Check files** and **Enforce verdicts** are on, shadow mode is off, and the upload is covered and inside the rollout percentage. Anthropic then checks the size limit, reads the labels and sends the frame. The upload waits, and the server has to reply within **File verdict timeout (ms)**. A verdict of `allow` lets the file continue as usual. A verdict of `deny` refuses that upload: Anthropic neither stores the file nor passes that upload to Claude.

*Known gap: oversized files.* The size check comes before the frame, so the label rule never runs on a file above the organization's limit. Anthropic refuses such a file by default. It isn't refused in shadow mode, outside the rollout percentage, or under **Allow with no check**, and in those three cases it passes unchecked. The team should review those settings alongside the label rule.